Guests message a hotel's concierge bot around the clock, so the bot's vendor wants to switch the hotel's Claude charges to the parent chain's organization with as little downtime as possible. When should the switch begin?

With Linked billing, part of the Claude Platform OAuth beta, a move between Claude organizations means unlinking the customer and linking them again. Requests that bill the customer are refused from the unlink until your back end exchanges the code of an approval for the other organization.

The gap lasts as long as the approval and exchange take, so start only when a person with the Admin or Billing role in the other organization is ready to approve. For the hotel, the vendor first confirms that such a person at the chain is available, then unlinks, sends them to approve, and exchanges the code.